**Q: skill-creator test runs are done. How do I see the results?**

Through a review script. The `skill-creator` skill in anthropics/claude-plugins-official instructs Claude to use `eval-viewer/generate_review.py` to show the user the results of the test runs, meaning the runs of Claude with access to the draft skill on a few test prompts. The same step lets the user look at the quantitative metrics.

This review belongs to the evaluation stage of the skill-creation loop, where results are judged both qualitatively and quantitatively. The feedback the user gives after looking at the results is what Claude draws on when rewriting the skill for the next round.